Two different situations on outdated Claude Desktop installs connected to Claude for Government can produce the same banner. One is an ended session on any version before 1.34493.0. The other is the **Apply settings from your organization?** approval request on versions before 1.32352.0, which comes with the words "bootstrap response is missing required field(s): inferenceGatewayBaseUrl". Either way, the banner reads **Configuration sync issue**. The remedy starts with installing the latest version of the app, after which the user signs in again or responds to the approval prompt.